An accountant at a small firm on a Claude Team plan starts a task with the **Cowork** option and asks Claude to use computer use for part of the job. It doesn't work, and he assumes a permission is missing, so he asks the owner to toggle settings until it does.

Toggling Cowork settings won't help here. On Team and Enterprise plans where members see **Chat** and **Cowork** as separate options, computer use doesn't work in tasks started with the **Cowork** option. The limit comes from how the task was started. For the requirements computer use has on these plans, the owner should read the support article Set up computer use for Team and Enterprise plans.